**Adding a network rule to a Claude Tag Bundle**

To let requests through or refuse them in the sessions that can use a Claude Tag Bundle, take the Bundle's `capp_` identifier and place it in this URL, then send a POST:

```
https://api.anthropic.com/v1/organizations/claude_tag/bundles/$BUNDLE_ID/domains
```

The stored rule is called a Bundle Domain, and this beta Claude API operation is Create Bundle Domain. A Bundle attached closer to the channel can override a block. Claude's fetch tool and GitHub API requests and Git operations fall outside the rule when the environment is hosted by Anthropic.